Not every bird sighting has a known species, so the developer of a birdwatching log marked that field `nullable` in the schema that shapes Claude's JSON answers. The schema worked on Claude Opus 5.5. On Claude Opus 5.6, the request returns a 400 error.

The keyword itself is the problem, because `nullable` isn't part of JSON Schema. With structured outputs, which hold a response to a schema, or with strict tool use, which does the same for tool calls, Claude Opus 5.6 returns a 400 error for most keywords that aren't part of JSON Schema. Acceptance by Claude Opus 5.5 doesn't show that a keyword will pass on the newer model.

Before switching, the developer should go through every output schema and every strict tool schema, then remove or replace `nullable` and any other nonstandard keyword.